# How to bring up self-hosted Claude Managed Agents with Docker Compose

These steps start the development stack on one machine: the server, its PostgreSQL database, and the workers that give each session its own sandbox container.

**1. Unpack the release archive.** Substitute your archive's name, minus `.tar.gz`, for `<archive>`. Later commands run from the `compose` directory.

```bash
tar -xzf <archive>.tar.gz && cd <archive>/compose
```

Check your umask first. With one stricter than `022`, other users lose execute permission on the binaries and the server container can't start them. If that happened, set the umask to `022` and extract a second time.

**2. Write the secrets file.** Compose looks for `.env` next to `docker-compose.yml`. Skip this command if an earlier run left one there, and keep that file.

```bash
(umask 077; set -C; cat > .env) <<EOF
CMA_PG_USER=cma_server
CMA_PG_PASSWORD=$(openssl rand -hex 32)
ANTHROPIC_API_KEY=sk-ant-...
CMA_SERVER__API_KEY=$(openssl rand -hex 32)
CMA_STORE__CREDENTIALS_ENCRYPTION_KEY=$(openssl rand -base64 32)
EOF
```

In an editor, put your Claude API key where `sk-ant-...` stands.

**3. Build, start and watch the log.**

```bash
docker compose up --build -d
docker compose logs -f cma-server
```

Press Ctrl+C once a line containing `msg="cma-server listening"` appears. That stops following the log.

**4. Ask the server whether it's ready.**

```bash
curl -s http://127.0.0.1:8400/cma-server/readyz
```

The answer you want contains `"status":"ready"`. A reply of `"status":"degraded"` in the first few seconds is normal while the server's first checks run. Begin troubleshooting if `degraded` persists or the status is `not_ready`.